Changing some of a project's tags in the Claude API does not require resending all of them. A POST to the path below merges its changes into the project's existing tags, and any tag key left unnamed in the request keeps its value. The same call handles both setting tags and removing them. Under Apps in the beta organization reference, it is named Update Project Tags.

```
POST /v1/organizations/apps/projects/{claude_project_id}/tags
```